A cluster inventory at a translation agency turns up a leftover Kubernetes Secret holding the credential that set up its MCP tunnel in Claude Enterprise. The developer fears that removing it will break the running Helm install.

It won't, because a running install doesn't need its setup token. Delete the Secret first, using the install's own name if it isn't `mcp-tunnel`:

```bash
kubectl -n mcp-tunnel delete secret tunnel-setup
```

Leave `certificates.setupTokenSecret` set as it is, since later upgrades and syncs work without the Secret.

The deletion doesn't revoke anything. Until the token is revoked or expires, its holder can add or revoke a certificate authority (CA) on the tunnel, so ask an Owner to revoke it under **Setup tokens** on the tunnel's page, and then check the tunnel's CAs. A Docker Compose install skips the Secret and the command.